**Claude model deprecation and retirement**

Deprecation and retirement are routine parts of the Claude model lifecycle, according to Anthropic. Older Claude models are deprecated, and they stop being publicly available once they are retired. Anthropic says it would like to keep past models open to the public while it continues to advance the frontier of safety and capabilities. Two practical limits currently prevent that: the overhead of maintaining older models and constraints on capacity.